**Design note: mapping Kubernetes service accounts to Claude API access**

**Context.** Our k3s cluster will authenticate to the Claude API with Workload Identity Federation (WIF). Like kubeadm, OpenShift and on-premise distributions, k3s signs OIDC JWTs for pods through projected service account tokens, with the API server as issuer. This is a native Kubernetes feature shared by all distributions.

**Provisioning.** Three Anthropic resources are needed: a federation issuer, a service account and a federation rule. The Claude Console wizard creates all three; it starts at `platform.claude.com/keys/workload-identity` with **Connect workload** and the **Kubernetes** tile. Sending identical values to the Admin API is the alternative. The person doing the setup needs permission to create those three resource types in our organization.

**Rule shape.** A rule matches the token's `sub` claim and the audience set on the projection, then targets an Anthropic service account:

```json
{
  "name": "onprem-inference",
  "issuer_id": "fdis_...",
  "match": {
    "subject_prefix": "system:serviceaccount:inference:inference-worker",
    "audience": "https://api.anthropic.com"
  },
  "target": {
    "type": "service_account",
    "service_account_id": "svac_..."
  },
  "workspace_id": "wrkspc_...",
  "oauth_scope": "workspace:developer",
  "token_lifetime_seconds": 3600
}
```

The resulting `fdrl_...` rule ID is placed in the pod's `ANTHROPIC_FEDERATION_RULE_ID` environment variable.

**Scope decision.** We considered `system:serviceaccount:inference:*`, where the final asterisk makes `subject_prefix` match by prefix across the namespace. Widening a rule that far is justified only when each service account in the namespace should share the same Anthropic service account. Other workloads run in `inference` and should not share it, so the rule names `inference-worker` in full.